Bash, offered as a tool to an agent on the Claude API, is broad: Claude gains programmatic leverage to perform almost any action. The cost falls on the harness, the developer's code that handles tool calls. It receives only an opaque command string, and that shape is the same for every action. A `grep` and a `git push` both arrive as a string to execute.